**Who should check the work on a long Claude Fable 5 run: the agent that wrote it, or something else?**

Something else, where you can arrange it. Separate verifier subagents, meaning additional agents that start with a fresh context and are delegated the job of checking, tend to outperform self-critique, where the working agent reviews its own output. Note the word "tend": this is a pattern and carries no guarantee for every task. Also make the verification explicit in the prompt for any long-running task. Tell Claude Fable 5 to set up a method for checking its work, name the interval at which to run it, and say that subagents should do the verifying against the specification.